**Claude Code signing certificate on macOS**

The certificate that signs Claude Code on macOS was replaced in Claude Desktop v4.23118.1 (2026-11-09) with a newer Developer ID certificate. It belonged to the same Anthropic team, Team ID Q6L2SF6YDW. Rules that match on the Team ID were unaffected by the change. Rules that pin the certificate itself needed the new certificate added beside the old one.